**Review comments on a pull request: "Cut Claude API cost by changing models"**

The pull request changes the model for two services in one commit. Service 1 moves to a newer model in the same tier. Service 2, a long-running agent, drops to the smallest Claude model. The repository has no eval.

**On ordering.** Model choice limits the intelligence ceiling, so it should follow the levers that don't. Lacking an eval, a swap is the riskiest edit we could make. If we build one, we can explore model and effort jointly and early, since an eval can catch a stronger model at lower effort turning out cheaper.

**On service 1.** Newer does not reliably mean cheaper. Claude Fable 5.2 at default effort cost more per solved task than Claude Fable 5.1 on a coding benchmark, and on one research benchmark it cost less while scoring lower. Please measure. Treat this as a full migration too: handle breaking changes, run the prompt audit again, and redo the effort sweep beginning at the new default.

**On service 2.** The smallest model suits high-volume jobs whose outputs can be checked. Long agentic loops are a poor fit. On knowledge questions it was far cheaper per question than the model one tier below Claude Fable 5.1, with markedly worse accuracy.

**On method.** Skipping tiers is too large a move. Sweep effort on the current model, and drop a single tier only after `low` passes. Verify that the target accepts our parameters, including the `thinking` configuration, reset effort to its default, and sweep again.